Claude Opus 5.6, Claude Sonnet 5.6 and Claude Opus 5.5 take their thinking depth from `output_config.effort`, which defaults to `medium`. The `thinking` parameter can be left out of the request:

```json
{
  "model": "claude-opus-5-6",
  "max_tokens": 1024,
  "output_config": {"effort": "high"},
  "messages": [{"role": "user", "content": "Review this plan."}]
}
```

Sending `thinking: {type: "disabled"}` or a `budget_tokens` thinking budget to any of the three instead makes the Claude API return a 400, `"thinking.type.disabled" is not supported for this model`.